# Writing Python checks for quantized Voyage AI output

A service that stores quantized Voyage AI embeddings benefits from tests that encode what each format looks like. An embedding is a numeric vector for a text, and quantization, chosen with `output_dtype` on models that support it, returns that vector at lower precision.

**Range checks.** With `int8` or `uint8`, an embedding is a list of 1-byte integers. Signed `int8` values fall between -128 and 127, and unsigned `uint8` values fall between 0 and 255.

**Length check.** With `binary` or `ubinary`, every 8-bit integer carries eight single-bit values, so the list has one eighth as many entries as the embedding has dimensions.

**Packing check.** Positive values map to 1, while zero and negatives map to 0. The leftmost bit is the most significant. This plain Python test reproduces the rule locally:

```python
values = [-0.03955078, 0.006214142, -0.07446289, -0.039001465,
          0.0046463013, 0.00030612946, -0.08496094, 0.03994751]

bits = "".join("1" if v > 0 else "0" for v in values)
assert bits == "01001101"

unsigned = int(bits, 2)
assert unsigned == 77          # ubinary, stored as uint8
assert unsigned - 128 == -51   # binary, stored as int8
```

The comparison is `v > 0`, not `v >= 0`, since an exact zero belongs with the negatives. The final two assertions separate the formats: `ubinary` converts the bit sequence directly into a `uint8`, whereas `binary` applies offset binary, taking 128 off the unsigned number to get an `int8`. Code that unpacks `binary` output adds 128 back before reading the bits.